**Does the Claude Console mark which user profiles have a customer connected through Linked billing? Our support staff would like to look it up.**

It does. A user profile is the record on your side that holds a customer's connection, and your User profiles page in the Claude Console displays a connected customer's profile as **Linked**. The limit for your support staff is visibility: only members of your organization with the Admin role see that status. Someone without the Admin role who finds no status on the page can't conclude that the link failed, and should have an Admin check. This applies to Linked billing, the Claude Platform OAuth beta feature that bills Claude API requests to a customer's own Claude organization.